A chief financial officer wants a sense of what money is at stake in a patent dispute over his company's product, and asks legal to forward him the first-pass analysis.

The damages posture step of the infringement-triage skill, in the ip-legal plugin of Anthropic's claude-for-legal repository, covers the topics behind that question for a utility patent. It addresses lost profits versus reasonable royalty (the Georgia-Pacific factors), marking, pre-suit notice and willfulness.

The step also carries a warning that bears on his request: reading the triage may itself factor into willfulness. The skill points to the willfulness note in the plugin's FTO (freedom-to-operate) skill, `fto-triage`, for more. It also cautions more generally that acting on a triage without attorney review is how companies end up facing, among other things, treble damages in patent cases.